**Pressed `Up` in Claude Code to retrieve my queue, but the `! npm test` entry is still listed. What gives?**

Shell commands have stricter take-back rules than messages. Claude Code returns a queued `!` command only if two conditions hold: the input box is empty, and nothing else is in the queue. When both are met, the command comes back and the input box switches to shell mode, the mode for running shell commands directly.

If either condition fails, the command stays queued, displayed with its `!` prefix, and Claude Code runs it once the current turn ends.